Rafael's Go service files every unfamiliar Claude API failure under "unknown error", and on-call staff cannot tell a failed media download from a rejected workspace change. He wants distinct cases.

Version 2.20.0 of the Anthropic Go SDK (anthropic-sdk-go), released on 2026-12-09, added several errors he can separate:

- `inference_geo_required` on messages
- `baa_confirmation_required` on workspace create and update
- `compliance_api_in_use` on compliance settings updates
- `linked_billing_required`
- `media_download_failed` and `media_processing_failed`

The release also added error codes for JSON value and document text limits. It added session error types for images and documents that an agent went on without, which helps Rafael notice when an agent continued without an attachment. After upgrading to 2.20.0 or later, he can give each of these its own case.